The `assistant` message holding the `compaction` block can be followed by recent turns when you create a Claude message thread from a threshold compaction summary (beta `compact-2026-01-12`). Those turns are kept word for word, and the request must end with a `user` message. On models with preserved thinking, leave the `thinking` and `redacted_thinking` blocks out of the turns you add. Without added turns, the thread starts from the summary alone.